**An unfamiliar line in `.git/config`**

While debugging a build script, Hiro, a release engineer, opens his repository's `.git/config` and finds `extensions.worktreeConfig` enabled. He doesn't remember typing it. Last week a teammate had sped up Claude Code's isolated copies of their monorepo with this project setting:

```json
{
  "worktree": {
    "sparsePaths": [".claude", "packages/my-app", "shared/utils"]
  }
}
```

The two are connected. Claude Code's `worktree.sparsePaths` setting checks out the listed directories, plus root-level files, through git sparse-checkout in the worktrees that `--worktree`, the `EnterWorktree` tool, isolated subagents, and background sessions create. While such a sparse worktree exists, git enables `extensions.worktreeConfig`.

The file affected is the repository's shared `.git/config`, which is why Hiro sees the entry from his main checkout even though the sparse tree is a separate worktree. It is an expected effect of using `sparsePaths`.